"I barely touched my Fable allowance this week, so I'll save the rest for the holiday catalog in December." The owner of a small ceramics shop, on a Claude Pro plan, is making a plan that won't work.

The Claude Fable 5.2 launch offer includes Fable models in the weekly usage limits of Pro plans and standard Team seats, up to 50% of those limits, for one week only. That week ends on November 16, 2026 at 11:59 pm PT. Fable models then go back to running on usage credits and stop drawing from the plan's weekly usage limits. Whatever remains of the 50% allowance doesn't carry over. An unused Fable limit reset, the one-time restore of usage spent on Fable models, expires at the same moment.

To get included Fable usage for the catalog, she needs to draft it before that deadline.